**Reusing an api.anthropic.com token-count payload on other clouds**

A conversation, a model ID, a system prompt, a thinking setting and tool definitions make up the sample payload for Claude's Token Count API at api.anthropic.com, and the samples for Microsoft Foundry and both Google Cloud routes (Anthropic managed and Google managed) repeat them. The system prompt and thinking setting take these shapes:

```json
"system": [{"type": "text", "text": "Today's date is 2024-06-01."}],
"thinking": {"type": "adaptive"}
```

Every tool definition supplies `name` and `input_schema`. The five shared fields are `messages`, `model`, `system`, `thinking` and `tools`, and only the Google managed sample sends a sixth, `anthropic_version`.